**Why did four problems disappear from Anthropic's SWE-bench Pro results for Claude Opus 5.5 and Claude Sonnet 5.5? Were they dropped because the models failed them?**

The cause was the grading environment, not model performance. Both models ran a version of the benchmark whose grading containers can reach only internal package mirrors. That version drops one problem whose test needs a live website, and on three more problems the reference solution itself fails in those containers. Removing those four from Anthropic's 482-problem subset leaves 478.

The Claude Opus 5.5 and Claude Sonnet 5.5 figures are counted over those 478 problems. So are the Claude Fable 5.1 figures shown beside Claude Opus 5.5 and the Claude Sonnet 5 figures shown beside Claude Sonnet 5.5.